Halfway through assembling a parts list for a custom greenhouse, a CAD helper's history gets condensed. The developer worries that a generic recap would lose track of which panels are finished and which come next.

With threshold compaction, the beta Claude Messages API feature enabled by a `compact_20260112` edit (header `compact-2026-01-12`), the default summarization prompt is aimed at resuming work. Defaults vary by model, and one of them shows the approach. It tells Claude that it has written "a partial transcript for the initial task above." It gives the summary's purpose as continuity, since the raw history "may not be accessible and will be replaced with this summary." It then asks for "anything that would be helpful, including the state, next steps, learnings etc." and requires a `<summary></summary>` block around the result.

For the greenhouse, finished panels are state and remaining panels are next steps.